**How to tell whether your administrator's gateway rollout reached your Claude Code session**

An organization-wide rollout of an LLM gateway, the proxy between Claude Code and the model provider, belongs to administrators. They deploy the gateway and also distribute its configuration, so a developer's first task is to check whether that configuration has already arrived.

1. Run `claude`. If the **Sign in to your organization's gateway** screen appears, press Enter and use your company account. On any other login screen, ask your administrator how to sign in or configure Claude Code yourself.
2. Inside a session, run `/status`, which opens on the **Status** tab. The `Anthropic base URL` line shows up only when a gateway address is set.
3. Work out which authentication method is active. Claude Code can authenticate through credential variables, the `apiKeyHelper` setting, or OAuth login.
   - An `Auth token` or `API key` line that names `ANTHROPIC_AUTH_TOKEN`, `ANTHROPIC_API_KEY`, or an `apiKeyHelper` confirms that a gateway credential is active.
   - `Unused API key` means the session is not using the key in `ANTHROPIC_API_KEY`. If that is your gateway key, turn on **Use custom API key** in `/config`.
   - A `Login method` line naming a claude.ai account, with no other line showing your gateway credential, means you need to set the credential yourself.
   - `Gateway sign-in` appears when your organization has you sign in with a company account. Run `/login` if it reads `not signed in`.
4. Close the menu and send any prompt. A normal response with no error confirms the connection.

For manual setup, ask the gateway team for the base URL and a credential, which is a key, a token string, or a command that fetches one.